Two tickets sit in a patent search startup's backlog, both sized as "change a setting." One asks that Anthropic keep none of the request data. The other asks to encrypt with a key the team controls in Google Cloud.

Neither ticket begins in the Claude Console. On Claude Models on Google Cloud (Anthropic managed), zero data retention (ZDR) is available on request. Customer-managed encryption keys (CMEK) work with Google Cloud KMS keys, but only after an Anthropic account representative turns CMEK on for the Anthropic organization that setup created. Once that is done, the developer opens the Claude Console and follows the CMEK setup for Google Cloud KMS: create the key, add it, verify it, and attach it.

One interaction is worth knowing before requesting ZDR: HIPAA readiness can be enabled in the Claude Console only for an organization without a ZDR arrangement.